The `header` field of a usage tag (beta) in Claude Desktop on 3P names the request header that carries the tag's value to the model provider, in Claude Desktop 19.28495.1 or later. The name can be up to 64 letters, digits, hyphens, and underscores; Claude Desktop ignores a tag whose `header` has any other character. Don't name a header that carries a credential. In the value, characters outside printable ASCII are percent-encoded, so `Zürich` arrives as `Z%C3%BCrich`.